An Excel workbook with the full model is one deliverable of a discounted cash flow (DCF) request such as "Build a DCF model for this technology company using the attached financials". Alongside the workbook, the listed output covers complete financial projections, free cash flow calculations and the computation of terminal value. It also includes an enterprise and equity value summary and the implied valuation multiples. Both this output format and the example request come from the `creating-financial-models` skill in Anthropic's claude-cookbooks repository.